**Q: My manager wants one number for how good our retrieval is, not a table of stats. We care about junk results and missed results about equally. What should I report?**

The F1 score fits that request. According to the Claude Cookbook's retrieval augmented generation (RAG) guide, F1 is particularly useful when you need a single metric to evaluate system performance, especially with uneven class distributions. The guide also recommends it for scenarios where both false positives and false negatives matter.

That matches your situation: junk results are false positives, which pull down precision (the share of retrieved chunks that are relevant), and missed results are false negatives, which pull down recall (the share of correct chunks retrieved). F1 balances both in one value between 0 and 1, computed as 2 × (Precision × Recall) / (Precision + Recall).